**Q: The Claude API gave me a 400 with `tag_key_archived`. What does that mean, and what am I still allowed to do with that tag?**

The code `tag_key_archived` means the project tag key you referred to is archived. Two restrictions follow. First, values cannot be added to an archived key. Second, a project that has a value for that key has only two options: the value can be removed, or it can be sent back unchanged. Changing it to a different value is not among them. The error arrives with HTTP status 400, and its `details` object is a `BetaTagKeyArchivedErrorDetails` holding `error_code: "tag_key_archived"`. It is documented in the Claude API's beta Project Tag Keys reference.